**We run GitHub Enterprise Cloud with data residency. Since it's a cloud product, I was going to follow the normal github.com steps to turn on Code Review for Claude Code. Is that the correct route?**

Use the GitHub Enterprise Server route instead. For GitHub Enterprise Cloud with data residency (`.ghe.com`), an Owner follows the GitHub Enterprise Server admin setup and enters the `ghe.com` hostname. The data residency product is distinct from self-hosted GitHub Enterprise Server, but that admin setup is how you connect it to Code Review, Claude Code's reviewer for GitHub pull requests.

If you aren't an Owner, ask one to complete this step. Code Review requires a Team or Enterprise plan and is unavailable to organizations that have zero data retention enabled.